**Comparison: Substack and Rippling as Decagon Customers**

Decagon builds Claude-powered customer support agents for both B2B companies (which sell to businesses) and B2C companies (which sell to consumers) in multiple industries. Its range runs from consumer platforms like Eventbrite to business software like Rippling. Anthropic's case study of Decagon describes two deployments in more detail, at Substack and at Rippling.

| | Substack | Rippling |
|---|---|---|
| Type of company | Self-publishing platform | Back-office platform for small businesses |
| People the agents help | Writers | Clients |
| Subject matter | Platform-specific questions, publishing issues, monetization options | Complex HR and payroll processes |
| What the agents do | Assist, troubleshoot and explain | Guide clients through processes while ensuring compliance with local regulations |

At Substack, a writer can bring an agent a question about the platform, get help troubleshooting a publishing problem, or have the monetization options explained. Rippling's deployment was a replacement: the company had been using automated decision-tree logic and swapped it for a Claude-powered agent.

The two companies deal in very different subjects, and Decagon CTO Ashwin Sreenivas credited Claude with handling company-specific rules. He described Claude as "uniquely skilled at understanding and following intricate, multi-step processes with high accuracy." He added that it can navigate the nuanced business logic of each company's support processes while catching potential errors before they happen.